`anthropic-version` is a request header accepted by Get User, the Claude API endpoint at `GET /v1/organizations/users/{user_id}` that retrieves an organization member by user ID. The header takes a string and is optional on this endpoint. Anthropic's example request for Get User includes it with the value `2026-10-21`, written in curl as follows:

```bash
-H 'anthropic-version: 2026-10-21'
```